After Claude requests a tool, a Ruby Model Context Protocol (MCP) client runs it on the server and needs two things back: whether it failed and what it produced. In the MCP client tutorial for Ruby, failure is detected with `result.dig("result", "isError") == true`, and the output is fetched with `result.dig("result", "content")`. The `result` comes from passing the name and input of Claude's request (`tool_use`) to the `mcp` gem's execution method, `@mcp_client.call_tool(name: tool_use.name, arguments: tool_use.input)`.